**People who have left still show up in our Claude usage breakdown. How do I hide them, and what's the catch?**

Use `exclude_deleted_users`, which you may know from the legacy Claude Enterprise per-user reports. In the beta Usage and Cost Analytics API it comes with two conditions. First, the request must also have `group_by[]=actor`; without that grouping you get a 400 error. Second, it removes only the rows whose `actor` is a user marked `deleted: true`. Rows belonging to other identities are kept, and so are rows with `actor: null`, which hold unattributed usage. For a list of nothing but current users, add the `actor_types[]=user_actor` filter so that those other rows are excluded too.